**Our OpenTelemetry export destination for Anthropic ended up disabled, and I assume the Terraform provider only tells us it's off, with no hint about who switched it off. Is that right?**

No, it reports more than that. In the Anthropic Terraform provider, which is in public beta, the `anthropic_beta_telemetry_destination` resource has a read-only attribute, `state.disabled.reason`. It sits under `state`, the attribute that shows whether the destination receives deliveries. From `state.disabled.reason` you learn whether a caller or the API disabled the destination, and in the case where the API did it, you also learn why. Being read-only, it isn't something you write in a configuration. To enable the destination again after the API disables it, use the Console or the API, since Terraform does not change `state`.